**Q: I'd like Claude Code to turn down MCP requests that send me to a browser link, but still show ordinary forms. Is there a small script for that?**

Use an `Elicitation` hook, which runs when an MCP server asks for user input. Link-based requests arrive with `"mode": "url"`, and exit code 2 declines a request. This bash script declines URL-mode requests plus any request it can't read, and leaves form requests to the dialog:

```bash
#!/bin/bash
MODE=$(jq -er '.mode // ""') || exit 2

if [ "$MODE" = "url" ]; then
  exit 2
fi
```

A request with no `mode` produces an empty string, so it goes to the dialog too. Install `jq` first: without it, the script declines every request it receives.